A client who has received a notice, been locked out, has a problem with conditions or disputes a deposit is asked five groups of questions under the fallback list in Anthropic's legal-clinic plugin. The interview establishes whether the housing is private, subsidized or public, what occurred, the lease terms and payment history, and habitability details such as repairs requested, how the landlord responded and what documentation exists. The notice date and court date, if there is one, gauge urgency. This list is the default housing intake of the plugin's client-intake skill, used absent a clinic template.